**I'd love to have Cowork log in to my bank and pay my bills each month. Is the built-in browser fine for that, or should I use the Chrome extension instead?**

Neither is recommended for that job. Anthropic strongly advises against using the Claude Cowork built-in browser (in the Claude Desktop app) or Claude in Chrome (the extension that works in your own Chrome browser) to manage or take actions involving sensitive information. That includes financial accounts, medical information and other people's personal data. Paying bills from your bank account falls under financial accounts, and because the advice covers both browsers, switching from one to the other doesn't change it.